Using a case or ticket ID as the code that an agent types to join a cobrowse session is possible when the app, rather than Zoom, generates the PIN. The same mechanism supports tying cobrowsing into a support ticket system that already exists, and it opens the way to building a custom agent UI through npm integration. The Zoom plugin's get-started guide credits all three uses to the Zoom Cobrowse SDK's Bring Your Own PIN mode, known as BYOP.